**`name`, `issuer_url`, and `audiences`: one label and two claim checks**

`issuer_url` and `audiences` in an `auth.issuers` entry tie a self-hosted Claude Managed Agents server to claims in an OpenID Connect token. The first must equal the token's `iss` claim, and the second lists the values that `aud` can carry.

```yaml
auth:
  issuers:
    - name: okta
      issuer_url: https://login.example.com/oauth2/default
      audiences: [api://cma-server]
```

`name` is a label for the issuer. It shows up in log lines and is recorded as part of each resource's creator, so don't change it once people have created resources.